When a pottery studio's booking assistant on Claude Platform is retired, its developer has two buttons available in the cloud key service: disable and delete. The studio's own key encrypts some of the data Anthropic stores, and he wants to know what each button does to that data.

This arrangement is customer-managed encryption keys (CMEK), in which Anthropic encrypts certain data at rest with a key the customer holds in AWS KMS, Google Cloud KMS, or Azure Key Vault. Either action separates Anthropic from the protected data. After the key is disabled, Anthropic loses the ability to decrypt that data within about an hour, so the cutoff should not be assumed to be instant. After the key is deleted, Anthropic has no way to recover the data it protected. The developer confirms that nobody needs that data before choosing deletion.